A coding instructor is preparing a handout on tools for working with documents, some for Python, some for JavaScript and one for the terminal. He wants to group four of them by the terms they are released under so students can see which ones match.

For pdfplumber, pdf-lib, qpdf and pdfjs-dist, the PDF skill's REFERENCE.md in the research-agent demo of anthropics/claude-agent-sdk-demos gives two groups. Under the MIT License it lists pdfplumber and pdf-lib. Under the Apache License it lists qpdf and pdfjs-dist.

The same reference also says what some of them are for. It recommends pdfplumber for structured data and tables, describes pdf-lib as a JavaScript library for creating and modifying PDF documents, and uses qpdf to repair corrupted PDFs and split large files. His handout therefore has an MIT column with pdfplumber and pdf-lib and an Apache column with qpdf and pdfjs-dist.